"Naive" is the term the Claude for Manufacturing time interview uses for a bare local timestamp, one that does not carry its zone. Until the zone is declared, such a timestamp cannot be safely compared to anything. The practical test is to open one file and look for an offset or a zone suffix on the timestamp. A naive data source with a declared zone is workable, and one with an undeclared zone is a blocking gap.